Priyanka maintains a support bot whose notes on shipping rules live in a Claude API memory store. One note has an outdated cutoff time, and she wants to correct that single document where it sits.

The call for this is Update a Memory, a beta endpoint in the Claude API's memory stores. It is a `POST` request whose URL carries two identifiers:

```
POST /v1/memory_stores/{memory_store_id}/memories/{memory_id}
```

The first path parameter, `memory_store_id`, names the memory store that holds the note, and it looks like `memstore_...`. The second, `memory_id`, names the specific memory to change, and it looks like `mem_...`. The prefixes help Priyanka put each value in the right slot: the `memstore_` string goes after `/memory_stores/` and the `mem_` string goes after `/memories/`. She sends the corrected text in the `content` body parameter and includes the header `anthropic-beta: agent-memory-2026-07-22`.